No single label such as "followed" or "ignored" fits an entire Claude agent prompt. Consider a measured scaffold that asked for both a plan file and a block of forced reasoning. The plan-file request was acted on in 17 runs out of 20. The reasoning ritual left no trace in any transcript once it was counted. Mixed outcomes like this are the expected result, so the engagement census, a transcript count of the artifacts that instructions demand, is evaluated separately for each instruction.